**"Confirm before writes" in the tres-cost-basis skill**

"Confirm before writes" is one of the guardrails of the tres-cost-basis skill in the TRES Finance plugin for Claude Code. It tells Claude to always confirm with the user before executing any mutation, meaning a GraphQL operation that writes to TRES Finance. The examples it names are a strategy change, a reevaluation, spec-ID rules (which pick specific lots for a disposal), a bulk fiat edit and triggering a calculation.